A QA tester at a recruiting startup files four bugs against a new Zoom-based interview page. Outgoing video never goes above 360p, the background replacement is missing, only one person's video shows at a time, and keyboard noise is not filtered out.

All four match one cause in the HD Video Resolution guide of the partner-built Zoom plugin, in Anthropic's knowledge-work-plugins repository: missing SharedArrayBuffer (SAB), a browser feature that requires Cross-Origin Isolation headers from the server. The guide says Zoom Web SDKs require SAB for sending 720p video, Virtual Background, gallery view with multiple videos, and background noise suppression.

Without SAB, the maximum sending resolution is 360p, rendering is limited to a single video, and neither virtual background nor noise suppression is available. The tester can confirm it with the check the guide uses:

```javascript
if (typeof SharedArrayBuffer === 'undefined') {
  console.warn('SharedArrayBuffer not available - HD features limited');
}
```